**Q: Can my subagents in Claude Managed Agents ask the advisor model for help too? And what do advisor calls cost?**

Only the session's primary thread can consult the advisor, so subagents can't. Consultations are billed at the advisor model's rates.

An advisor is a model that the primary thread consults mid-turn for guidance, such as planning an approach or reviewing work, while the primary thread goes on doing the task itself. It fits when you want one agent to carry out the work and want another model's judgment at key moments, like initial planning or a final review.

This is part of multiagent orchestration in Claude Managed Agents (beta). Advisor models are not available on Amazon Bedrock.